Adding the full-page Zoom meeting experience, known as Client View in the Zoom Meeting SDK for Web, to a project that uses npm takes two steps. First the package is installed with `npm install @zoom/meetingsdk --save`. Then application code pulls in the API object with `import { ZoomMtg } from '@zoom/meetingsdk';`. Both steps refer to the same package, `@zoom/meetingsdk`.